**`CLAUDE_RUNNER_CLAUDE_BIN`**

`CLAUDE_RUNNER_CLAUDE_BIN` is an environment variable that holds the absolute path to the runner's own binary. Wrapper scripts, which run inside the session before Claude starts, receive it in Claude Code self-hosted environments, currently a public beta on Team and Enterprise plans. Call `decode-token` through this path instead of a PATH-resolved `claude`, so that the session token is decoded by the same binary the runner uses.

```bash
"$CLAUDE_RUNNER_CLAUDE_BIN" self-hosted-runner decode-token
```